**The BILL Integration for Claude: An Overview**

BILL has a listing in the Claude marketplace, at claude.com/marketplace/plugins/bill, where it appears under the tagline "Finance answers, where you are". The listing describes a connection between BILL and Claude that gives visibility into three areas of a company's finances: payables, receivables and spend. Payables are the amounts a company owes to others, and receivables are the amounts that others owe to the company.

The listing names two kinds of work for the integration. The first is search, which covers four types of record: bills, payments, invoices and card transactions. The second is summary, in which Claude reports on what is due, what is outstanding or what is trending.

Those three financial areas also shape the integration's toolset. A tool is a named operation that Claude can call through the connection, and BILL supplies ten of them. Each tool's name begins with a prefix for its area. Six tools start with `payables_`, two start with `receivables_`, and two start with `spend_`, so payables accounts for more than half of the set.

Two conditions govern access. The integration is read-only, which means that Claude can look at BILL data through it but cannot change that data. It also runs as each signed-in user. The listing phrases this as "same data, same access, same permissions as BILL itself", so a person working through Claude has the reach that their BILL permissions already give them.